**Claude Opus 5.5 and rule-based image checks**

Claude Opus 5.5 can check any folder of images against a written set of rules. The rules might be brand guidelines for marketing assets, accessibility rules for UI screenshots, or a style guide for a batch of design exports. The model holds the rules document and the images together and compares one with the other across the whole folder. In Claude Cowork, a project pointed at that folder gives the model both the rules and the images to work from.